**`system:serviceaccount:<namespace>:<name>` as a complete subject**

`system:serviceaccount:<namespace>:<name>` is the form of the `sub` claim in a Kubernetes projected service account token. Written out in full, with no trailing `*`, as the `subject_prefix` of a Workload Identity Federation (WIF) rule, it pins that rule to one namespace and one service-account name. For a service account called `report-builder` in the namespace `analytics`, the field reads:

```json
"subject_prefix": "system:serviceaccount:analytics:report-builder"
```

Pinning this way is a recommended step in scoping which pods can exchange their tokens for Claude API access.